When you don't remember which Claude API resources the Anthropic CLI (`ant`) exposes, or which flags a given command needs, the CLI can tell you itself. To find the resource names, run `ant --help`. Once you have picked a subcommand, for instance the one that retrieves an agent, type it out and add the same flag at the end: `ant beta:agents retrieve --help` displays that subcommand's flags.